**Picking a pattern for the CLAUDE.md files Claude Code should skip**

If you want Claude Code to keep the root CLAUDE.md while ignoring each package's own CLAUDE.md, write `"**/packages/*/CLAUDE.md"`. Where a family of packages has names starting with `legacy-` and their rules should be dropped too, write `"**/packages/legacy-*/**"`. For exactly one file, give its absolute path, as in `"/home/user/monorepo/legacy/CLAUDE.md"`. Each of these strings is an entry for the `claudeMdExcludes` array in a Claude Code settings file.